The developer of a payroll assistant has set most of her tools to load on demand and now wants smaller requests. Since Claude doesn't see those tools at first, she plans to drop them from the request body, or to send them only on the first turn.

That plan conflicts with how the Claude API's tool search tool works. The `defer_loading` flag decides what enters Claude's context window. It has no bearing on what the request must carry. Every request needs the full definition of every tool in the `tools` array, deferred ones included.

The reason is that the search runs server-side. The API needs the definitions to search them, and again to expand `tool_reference` blocks, the pointers to discovered tools, into complete definitions for Claude. On Claude 4.5 and later models, which support tool search, she sends the same array each turn: the search tool plus all her definitions.